`metrics.json` is the output of the executor agent in skill-creator, a plugin in Anthropic's anthropics/claude-plugins-official repository. It is located at `<run-dir>/outputs/metrics.json`. Its `tool_calls` object gives a count per tool type, and `total_tool_calls` is the sum of all tool calls. In the schema's example the counts add up to 18:

```json
"tool_calls": {
  "Read": 5,
  "Write": 2,
  "Bash": 8,
  "Edit": 1,
  "Glob": 2,
  "Grep": 0
},
"total_tool_calls": 18
```